The `running` dict in Anthropic's Python async tool loop example holds the tool calls that are still in progress in the background. Each key is a `tool_use_id` from Claude's Messages API response, and each value is the future returned by submitting work to a `concurrent.futures.ThreadPoolExecutor`. Below, `run_tests` is the slow function and `package` is its input:

```python
from concurrent import futures

executor = futures.ThreadPoolExecutor()
running: dict[str, futures.Future[str]] = {}

running[tool_use_id] = executor.submit(run_tests, package)
```